**`EnvironmentWorker` and memory store directories**

`EnvironmentWorker` is the SDK helper that polls for work and executes tools for a `self_hosted` Claude Managed Agents (beta) environment. When a session has `memory_store` resources, the worker downloads each store to `/mnt/memory/<store-name>/` and syncs it on an interval. A `cloud` environment works differently: Anthropic mounts the store at `/mnt/memory/<name>/` as a live FUSE mount.